Installing only `anthropic-java` gives a Java project `AnthropicOkHttpClient`, but it does not bring in cloud platform integrations or the client-side MCP helpers. A project that needs one of those keeps the `anthropic-java` dependency and declares a second one, with a matching version number on both. The Anthropic Java SDK calls these extra packages add-ons, and each has its own artifact name, such as `anthropic-java-mcp` for the MCP helpers.